**Will automatic downsizing rescue an enormous image?**

Claude shrinks oversized images by default, but only up to a point. Past 8,000 px on the longest side, or past the tighter per-image limit that many-image requests impose, the Messages API issues a separate rejection that no resize preference avoids. Likewise, forbidding a resize doesn't freeze an image completely: the API still corrects orientation, converts formats, and pads, with padding removing no content. Resizing is the sole step decided by `oversized_image`, the `"downsize"` or `"error"` setting in an image block's `transformations` field.